Preparing a deposition outline, a paralegal at a firm needs to know which materials she can feed into a production-based timeline. Step 1 of the `/chronology` skill in Anthropic's claude-for-legal repository lists them for `--documents` mode, the default for firm associates and paralegals.

She can point Claude at a production directory or manifest, which it reads by Bates range and date. If an eDiscovery MCP connector is available for Everlaw, Relativity, DISCO or Aurora, Claude pulls from it by custodian and date range. Should she provide raw custodial mailboxes or drive exports, Claude reads those too. The last item covers shortfalls: when coverage looks thin for a key custodian or date range, Claude is told to prompt her.